In a video studio's asset-organizing agent, a home-made callback waves through harmless actions and stops to ask a producer about risky ones. It relies on `permission_mode` and `can_use_tool` in the Claude Agent SDK (`permissionMode` and `canUseTool` in TypeScript).

Claude Managed Agents (beta) expresses this as a `permission_policy` set per tool (`permissionPolicy` in Java and PHP, `PermissionPolicy` in C# and Go). Three values exist: `always_allow`, `always_ask` and `auto`. The studio can give low-stakes tools `always_allow` and choose `always_ask` where a producer should review every call. When a call pauses for approval, the client sends a `user.tool_confirmation` event with the decision. With `auto`, the server evaluates each call, and one it evaluates as safe runs without reaching the studio's client at all.